**Questions and answers: what goes into a session container on a self-hosted Claude Managed Agents server**

*How should workers run once a team is past experimenting?*

Workers are the processes that execute a session's tool calls. For anything more than a local experiment on a self-hosted Claude Managed Agents server, start one container for each session, for example from a spawn script, and run `ant beta:worker run` inside it. The layout matches the one used for self-hosted sandboxes, with three changes: the environment key stays out, the work item's secret goes in, and the server address must work from inside the container.

*Why can't the container have `ANTHROPIC_ENVIRONMENT_KEY`?*

That key opens too much. The server honors it for every session in the environment, while a container has business with exactly one session.

*What does the container authenticate with, then?*

It uses the work item's secret, which the server accepts for that one session and no other.

*Is the secret passed as `ANTHROPIC_WORK_SECRET`?*

No. Where the self-hosted sandbox setup sets that variable, write the secret to a file that only the container's user can read, and set `ANTHROPIC_WORK_SECRET_FILE` to the file's path. One way to deliver it is to pipe the secret to the container's standard input and have the container save it before the worker starts. The path below is only an example, and `...` stands for the worker's arguments:

```bash
umask 077
cat > "$HOME/work-secret"
export ANTHROPIC_WORK_SECRET_FILE="$HOME/work-secret"
exec cma-with-egress cma-with-repositories ant beta:worker run ...
```

The two `cma-with-` commands are wrapper scripts from the release archive that prepare egress and repositories before the worker starts.

*Can `ANTHROPIC_BASE_URL` keep the value used with the quickstart stack?*

It can't. `http://127.0.0.1:8400` is not an address that a session's container can reach, so set the variable to a server address that is reachable from there.